Halfway through linking Claude to her studio's game repositories, Aiko was pulled into a playtest. Back at her desk the next morning, she can't remember whether she stopped at the account connection, the app install, or the single sign-on.

She doesn't have to retrace everything. Claude Code's Projects, in public beta on Pro, Max, Ultra, Team, and Enterprise plans, lets Claude coordinate related work as parallel threads, and it reports unfinished GitHub setup. The setup has three steps: connecting a GitHub account, installing the Claude GitHub App on the repositories, and authorizing SSO where an organization enforces it. When one is incomplete, both the **New project** dialog and the project page name the missing step and link to the place where you finish it. Aiko follows that link, completes the step there, and clicks **Check again** if the dialog offers that button.